The conversation you need isn't always the latest one. To pick a specific earlier Claude Code session, use the form that matches where you are. At the shell, this command presents a list to choose from:

```bash
claude --resume
```

From inside a running Claude Code session, type this slash command instead:

```text
/resume
```